`generateCobrowseToken(userId, userName, roleType)` is the example function in the Zoom plugin's Cobrowse SDK get-started guide that creates a JSON Web Token on the server. It sets `iat` to the current time in seconds and `exp` to that value plus 3600, so the example token is valid for one hour.

```javascript
const iat = Math.floor(Date.now() / 1000);
const exp = iat + 3600; // 1 hour
```

Both values are then placed in the token's payload.